Brand guardrails and support policies are possible sources for the rules a Claude support chatbot should follow. A customer support prompt on the Claude API should spell out the important ones as instructions on what to do and what to avoid with customers. Anthropic's Python example for Acme Insurance numbers its rules and keeps them in a constant of their own, `ADDITIONAL_GUARDRAILS`, excerpted here.

```python
ADDITIONAL_GUARDRAILS = """Please adhere to the following guardrails:
...
3. Do not speculate about future product offerings or company plans.
...
"""
```